**At what point do a bucket's name and KMS key get bound to our organization? At registration, or later?**

The line to watch is first use by a workspace. With customer-owned storage for Enterprise Frontier Safeguards (EFS, in beta) on Claude Platform, once any workspace in your organization has used the bucket, treat three things as tied to that organization: the bucket name, the KMS key, and the IAM roles.

Keep that in mind when you later detach the Amazon S3 bucket or delete its External Storage, which is Anthropic's record of the bucket. The guidance depends on whether a workspace has used the bucket, so plan on those three staying tied to your organization.